`owner_type` is an optional query parameter of List Plugins (`GET /v1/organizations/plugins`) in the Claude API, and it has two values. `organization` selects Plugins in the organization's plugin marketplaces. `user` selects Plugins in members' personal plugin marketplaces.

```
GET /v1/organizations/plugins?owner_type=user
```

Only Claude Enterprise organizations can call the Plugins API. Claude Platform (Claude Console) organizations and organizations with HIPAA readiness enabled are excluded.